**Pushing an already accurate coding agent further**

Current Claude models, among them Claude 4.6 and later and Claude Haiku 4.5, hallucinate less in agentic coding and give more accurate answers grounded in the actual code. Teams that want still more of that behavior can add an instruction that bars statements about code until Claude has looked, unless it is sure of the correct answer, and that requests "grounded and hallucination-free answers." Anthropic supplies this instruction in its sample prompt enclosed in `<investigate_before_answering>` tags.